**Decision guide: which Verity by Codacy component fits the request**

The Verity by Codacy plugin in the Claude marketplace has six components, named analyze, feedback, init, insights, learn and memory. The guide below matches four common requests to the component that serves each.

**The project does not have Verity yet.** Use init. It asks the setup questions in the session, signs in and runs the install. The questions are about sign-in and about the Standard, where the user either takes the team's Standard or has project rules written from a repo profile.

**The user wants the current change reviewed.** Use analyze. On demand, it runs an independent AI review and gives a second opinion on quality, on security and on whether the code does what its stated intent says.

**The user asks what Verity has learned.** Use learn. It shows and manages the durable knowledge Verity has accumulated about the project, namely the decisions, patterns, gotchas and conventions extracted from past analysis runs.

**The user wants to tell the Verity team something about Verity.** Use feedback, which sends the user's words to the Verity team verbatim. A condition applies: it is to be used only when the user explicitly asks to send feedback. A passing remark about the plugin is not such a request.